**What does Cogent actually do? I keep seeing it listed as a Claude customer.**

Cogent is a North American cybersecurity startup that describes its work as that of an applied AI lab. It builds agents on the Claude Platform that automate critical security tasks for Fortune 1000 enterprises. Its emphasis differs from much of the market: many security tools concentrate on finding vulnerabilities, while Cogent concentrates on getting them fixed. To do that, it automates three kinds of work across the full vulnerability lifecycle, namely investigating findings, prioritizing them and remediating them. Anthropic's customer story about the company is titled "Cogent resolves security threats 97% faster with Claude."